The integration-management skill in Anthropic's claude-for-legal corporate-legal plugin ends its `--contracts` mode by creating a tracker entry for each acquired contract. An entry holds the extracted fields (counterparty, type, value, assignment mechanism and tier) plus an initial status that depends on the tier:

- Tier 4 (auto-assign): `no_action`
- Tier 3 (change of control): `coc_triggered`
- Tiers 1 and 2 (consent needed): `consent_pending`
- Contracts not yet reviewed: `not_reviewed`